To see what newly committed orders do to the next 60 days, an owner can turn to "cash forecast" (`cash-flow-snapshot`). For the end of the period there is "close the month" (`/close-month`), and for the moment vendor bills land, the natural next step is "pay the bills" (`/pay-the-bills`). No more than three such offers are to be made, leaving out any the owner turned down earlier in the session. That is the after-run guidance Claude receives from restock, a skill in the Small Business plugin by Anthropic.